Nadia supervises a billing queue. Her classifier already shows Claude similar past tickets, yet staff still re-sort a few borderline messages by hand. "I have a question about my bill" and "This charge seems wrong" share a topic, but the first is a Billing Inquiry and the second a Billing Dispute. Telling them apart depends on intent and tone.

Chain-of-thought (CoT) prompting fits here. It asks Claude to "think out loud" before making the classification decision, which helps catch subtle distinctions that direct classification can miss. The Claude Cookbook guide "Classification with Claude" adds it with Claude Haiku 5.5 (`claude-haiku-5-5`) once edge cases remain ambiguous after retrieval-augmented generation (RAG), the step that supplies similar labeled examples. Nadia's developer keeps those examples in the prompt and asks for step-by-step reasoning in `<scratchpad>` tags before the final `<category>` label.